**Looking up, changing and removing organization users in Rust**

Reading one organization user is `GET /v1/organizations/users/{user_id}`, and changing that user is a `POST` to the same path; either way the result is an `OrganizationUser`. A `DELETE` on the path removes the user and returns `UserRemoveResponse`. For a listing, `GET /v1/organizations/users` returns `Page<OrganizationUser>`. The Anthropic Rust SDK puts these on `client.organization().users()` as `retrieve(UserRetrieveParams)`, `update(UserUpdateParams)`, `remove(UserRemoveParams)` and `list(UserListParams)`. That accessor offers no `create` call for making a user.

```rust
// UserListParams -> Page<OrganizationUser>
client.organization().users().list(list_params).await
// UserRemoveParams -> UserRemoveResponse
client.organization().users().remove(remove_params).await
```